A developer running an interactive fiction app on the Claude API tags each request with the player's account name in `metadata.user_id`. He assumes the tag keeps players separate if one of them misbehaves.

That field is only free text. Without user profiles, all of his players' requests arrive under his organization, and `metadata.user_id` is at most what tells them apart. Anthropic runs automated safety classifiers over API traffic, so a single player can trigger an enforcement action that applies to the entire organization.

A Claude Platform user profile is the better tool: it lets Anthropic tell one end customer's requests apart from the developer's and from other customers'. He creates one for each player with `POST /v1/user_profiles` and sends its ID on every request for that player. A restriction or ban can then apply to one player's profile instead of his whole organization.